A custom IAM policy written with SigV4 signing in mind is incomplete for a principal that presents an API key to Claude Platform on AWS. Granting API actions such as `aws-external-anthropic:CreateInference` is only one part. Like every caller, the principal needs the two AWS STS actions, `sts:GetWebIdentityToken` and `sts:TagGetWebIdentityToken`. Key-based callers need one more permission, which corresponds to no API route and binds to no workspace ARN. For that reason it is allowed on `"Resource": "*"`. The action is `aws-external-anthropic:CallWithBearerToken`.